A freelance developer inherits a client's old Python automation that builds its settings with `ClaudeCodeOptions`. The current examples she finds all use a different class name, and she wonders what else moved.

The project was written for the Claude Code SDK, meaning versions before 0.1.0. Upgrading to the Claude Agent SDK for Python, installed with `pip install claude-agent-sdk` on Python 3.10+, crosses version 0.1.0, which brought breaking changes and new features. `ClaudeCodeOptions` was renamed to `ClaudeAgentOptions`. System prompt configuration was merged. Settings control became explicit. Programmatic subagents and session forking were added as new features.

Her first edit is the rename:

```python
from claude_agent_sdk import ClaudeAgentOptions

options = ClaudeAgentOptions(
    system_prompt="You are a helpful assistant",
    max_turns=1
)
```

She then reviews how the old code configured its system prompt and settings, since both areas changed at 0.1.0. The SDK's changelog entry for that version has the details.